The deployment runs resource in Claude Managed Agents (beta) is spelled `client.beta.deployment_runs` in the Python SDK and `client.beta.deploymentRuns` in the TypeScript SDK. It exposes the records written for each trigger attempt of a deployment. Its `list` method takes `deployment_id`, plus an optional `has_error` filter that restricts results to failures. The SDK sets the `managed-agents-2026-04-01` beta header automatically. In Python:

```python
for run in client.beta.deployment_runs.list(deployment_id=deployment.id, has_error=True):
    print(run.created_at, run.error.type, run.error.message)
```